**Test plan: a Python retry that continues a refused Claude answer**

*Code under test.* After a refusal on the Messages API, this logic redeems fallback credit (beta, `fallback-credit-2026-07-01` on both requests) by retrying on `claude-opus-4-8`. The `send` helper wraps `client.beta.messages.create` and passes `fallback_credit_token=token or anthropic.omit`.

```python
def continuation(content):
    blocks = [block for block in content if block.type != "tool_use"]
    if blocks and blocks[-1].type == "text":
        blocks[-1] = blocks[-1].model_copy(update={"text": blocks[-1].text.rstrip()})
    return {"role": "assistant", "content": blocks}


response = send("claude-opus-5-5", messages)
details = response.stop_details
if details and details.type == "refusal":
    token = details.fallback_credit_token
    if details.fallback_has_prefill_claim:
        messages = [*messages, continuation(response.content)]
    response = send("claude-opus-4-8", messages, token)
```

*Case 1: `fallback_has_prefill_claim` is `true`.* This `stop_details` field says that the partial response can be continued. Assert that exactly one assistant message was appended at the end. With that message, `claude-opus-4-8` resumes where the refused content stops, and server tools that already ran do not run again.

*Case 2: the claim is not true.* Assert that `messages` is unchanged and that the retry still goes out with the token.

*Case 3: a tool call with no result.* Feed in content that contains a `tool_use` block, and assert that the block is absent from the assistant message.

*Case 4: order of cleanup.* Use a text block ending in spaces, followed by a `tool_use` block. Tool calls are removed first and whitespace is trimmed second, so the text block becomes last and loses its trailing spaces.

*Case 5: nothing left to trim.* With an empty list, or a last block that is not `text`, assert that no trimming is attempted.

*Case 6: no token.* Some refusals carry none. Assert that the parameter is omitted, and record the known cost: such a retry can rerun and rebill server tools.